**Q: I'm building a pre-call screen with a camera picker, a preview, and mic and speaker dropdowns. Which Zoom Video SDK calls cover that on Windows?**

Two helpers cover it, per the Windows Video SDK guide in the partner-built Zoom plugin (`anthropics/knowledge-work-plugins`). `IZoomVideoSDKVideoHelper` has `getCameraList()`, whose `IZoomVideoSDKCameraDevice` entries expose `getDeviceId()`, `getDeviceName()` and `isSelectedDevice()`. It also has `switchCamera(deviceId)`, `startVideoCanvasPreview(hwnd, aspect, resolution)` for the preview, and `startVideo()`/`stopVideo()`. For sound, `IZoomVideoSDKAudioHelper` lists devices with `getMicList()` and `getSpeakerList()` and picks them with `selectMic()` and `selectSpeaker()`. The audio helper additionally offers `startAudio()`/`stopAudio()` and `muteAudio(user)`/`unmuteAudio(user)`. You get the two helpers from the root `IZoomVideoSDK` object with `getVideoHelper()` and `getAudioHelper()`.